"Which files do you need from me?" asks a contractor who is connecting Claude to a marina's berth reservation system. He has a folder with the signing authority's certificate and its key, and he is about to zip the whole folder for the client.

Only `ca.crt` should go. For an MCP tunnel in Claude Enterprise with your own certificates, the certificate authority (CA) key stays secret, and the certificate file is sent to an Owner, meaning an Owner or Primary Owner.

That person opens **Organization settings > Tunnels** in claude.ai (https://claude.ai/admin-settings/tunnels), goes to the tunnel's page, and adds `ca.crt` with **Add certificate**. This has to happen before the contractor deploys a server certificate from the CA, because requests fail unless that CA is active on the tunnel.